# How to Sign an Agent Token for Zoom Cobrowse

These steps follow the JavaScript example in the Cobrowse SDK authorization reference of the partner-built Zoom plugin, found in Anthropic's knowledge-work-plugins repository. The result is a JWT, a signed authentication token, for an agent: the support staff member who views a Cobrowse session.

**Step 1: Work on the server.** The plugin's security rules say to generate tokens server-side only and never to expose the SDK Secret in client code.

**Step 2: Put each credential in its place.** The SDK Key goes inside the payload, as the `app_key` claim. The SDK Secret is passed to the signing call.

**Step 3: Set the timestamps.** In the example, `iat` (issued at) is `Math.floor(Date.now() / 1000)`, the current time in seconds. `exp` (expiration) is the same expression plus 3600, so the token lasts one hour. The security guidance itself asks for reasonable expiration times, and one hour is the value the example uses.

**Step 4: Sign with HS256.**

```javascript
const agentPayload = {
  user_id: "agent_456",
  app_key: "YOUR_SDK_KEY",
  role_type: 2,
  user_name: "Support Agent",
  iat: Math.floor(Date.now() / 1000),
  exp: Math.floor(Date.now() / 1000) + 3600
};

const token = jwt.sign(agentPayload, SDK_SECRET, { algorithm: 'HS256' });
```

The `algorithm` option matches the header that Cobrowse tokens carry, `{"alg": "HS256", "typ": "JWT"}`.

For a customer token, the plugin's example uses the same claims and the same `jwt.sign` call, with `role_type: 1` and the customer's own `user_id` and `user_name`.